**From repeated entries to a single cause**

A history edit in a Claude API conversation happens once, but its evidence repeats. On models with preserved thinking, including Claude Fable 5.2 and Claude Mythos 5.1, each `thinking` block is bound by its `signature` to the `system` prompt, the tool set and the messages that preceded it. When one of those parts changes, the blocks after the edit fail the check. In `drop_block` mode the API removes them and lists them in `input_transformations`, and it does so again whenever a later request replays them.

Consider a conversation of ten turns that the application alters only at turn 3. Eight responses carry entries. Summing entries across requests treats that as many failures, while the conversation has one break. The correct tally is therefore the number of newly dropped blocks in each conversation.

The replay script `drop_block_probe.py` works this way. It recognizes a dropped block by its signature, retains the entry's path in the record, and summarizes each conversation:

| Item | What it tells you |
|---|---|
| `first_break_turn` | The turn at which the conversation first broke |
| `distinct_dropped_blocks` | The turns of reasoning that the conversation lost |
| Patterns seen | The kinds of mismatch reported |

Two uses follow. Across the whole set of test conversations, the fraction that have a first break is the baseline against which each fix is measured. Within one conversation, the first-break turn points back to the code. An application that logs a digest of the three bound parts (the canonical `system`, the name-keyed `tools`, and `messages` up to each replayed thinking block) can find the request where that digest changed. That request is the first one sent after the edit, so the code that ran just before it is the place to look.